**Worked Example: A Modular Claude Code Plugin with a Fully Equipped Skill**

Suppose a developer wants one Claude Code plugin with a core feature set, two optional add-ons and a detailed skill for API testing. Two patterns from the plugin-structure skill (plugin-dev plugin, anthropics/claude-plugins-official) fit this plan.

The first is "Plugin Within Plugin", which the skill recommends for modular functionality, optional features and plugin families. The developer creates a single manifest at `.claude-plugin/plugin.json`. Core functionality goes in `core/`, which has its own `commands/` and `agents/` directories. The add-ons go in `extensions/extension-a/` and `extensions/extension-b/`, and each of those also contains `commands/` and `agents/`.

The manifest then lists every nested command directory in its `"commands"` array:

```json
{
  "commands": [
    "./core/commands",
    "./extensions/extension-a/commands",
    "./extensions/extension-b/commands"
  ]
}
```

The second pattern is "Skill with Rich Resources", in which one skill directory holds every resource type. A skill is content that Claude Code loads when the task context matches its description. The developer builds `skills/api-testing/` with five parts:

- `SKILL.md` is the core skill, about 1500 words in the reference's example. It gives the overview and says when to use the other resources.
- `references/` holds detailed guides, such as `rest-api-guide.md` and `graphql-guide.md`, that are loaded as needed.
- `examples/` holds copy-paste code samples, such as `basic-test.js`.
- `scripts/` holds executables, such as the test runner `run-tests.sh`.
- `assets/` holds templates and configurations, such as `test-template.json`.